**Q: MCP tool results in Claude's beta Messages API are text only, aren't they? I was going to parse them all as strings.**

No, they can also contain images. The type for MCP (Model Context Protocol) tool result content is `BetaMCPToolResultContent`, a union of two block types. One is `BetaTextBlock`. The other is `BetaMCPToolResultImageBlock`, which holds an image that an MCP tool returned. A parser should handle both kinds of block.

One detail affects how the text blocks should be read. When an image is left out of the result, a `text` block takes its place. A `BetaTextBlock` in an MCP tool result may therefore be standing in for an omitted image, and an image returned by the tool does not always arrive as an image block.